**`thread.params` preserves cache breakpoints**

`thread.params` (Python name) supplies the fields and conversation for starting a new thread with the Claude SDK's message thread helper, a beta feature. A thread started this way sends each message exactly as you gave it. That includes any `cache_control` breakpoints, the markers used for prompt caching. Count them before the first turn, because the request has to stay within the limit of 4.